**We join a Slack channel for each MCP event subscription. If a polling client just vanishes, won't we sit in that channel forever?**

The SDK prevents that leak with leases. In the non-normative SDK guidance of SEP-3415, the MCP Events Extension created 2026-10-05, poll subscriptions are leased because a polling client never announces that it is leaving. A lease key identifies the subscription by principal, event name and arguments. The first time a key appears in an `events/poll` request, the SDK fires `on_subscribe`, your setup hook, and you join the channel. Every later poll for the same key renews the lease. Once the lease expires without renewal, the SDK fires `on_unsubscribe`, your teardown hook, and you leave the channel. A client that vanishes therefore holds the upstream resource only until its lease runs out.